**Managing built-in tools and tool search in Claude Desktop on 3P**

To set a policy for built-in tools in Claude Desktop on 3P (third-party deployments), an administrator uses the setting named "Built-in tool policy", whose key is `builtinToolPolicy`. Turning built-in tools off falls under "Disabled built-in tools", the key `disabledBuiltinTools`. Switching on tool search is the job of "Enable tool search", or `toolSearchEnabled`. The Capabilities category of the managed configuration holds this trio, and every one of them also works with the Admin Console.